**Q: Can I really just type what I want automated and get a running Fusion workflow, or does the CrowdStrike Falcon Fusion plugin only draft the YAML?**

According to its Claude marketplace listing, the CrowdStrike Falcon Fusion plugin goes well past a draft. It builds Falcon Fusion workflows from a natural language prompt. You describe what you want to automate, and Claude first discovers real action IDs from the live API. It then authors the workflow YAML with correct schema and CEL expressions and validates that YAML against the Charlotte JSON schema. After validation, Claude imports the workflow to your CID, releases it, and triggers execution.